Claude Duet is the proactive work agent that Anthropic said it built to be a partner in the upkeep that fills a workday. In its December 10, 2026 announcement, Anthropic described that upkeep as keeping track of what is happening, updating documents, and communicating across different apps. It noted that senior executives often have staff to help with such work, while most people handle it themselves. The stated aim was to let more people make room for the decisions and projects that matter most.